A spreadsheet uploaded to a claude.ai chat with code execution on is copied so that the chat can run code against it. That working copy goes away only when every chat that uses the file is deleted, which a Claude Enterprise organization does per chat in the Compliance API. The call below is permanent and needs the `delete:compliance_user_data` scope. Delete file, the endpoint that might seem the natural choice, leaves the code execution copy in place.

```bash
curl --fail-with-body -sS -X DELETE \
  "https://api.anthropic.com/v1/compliance/apps/chats/claude_chat_01H5CWunD7RpVJ5bHa8RCkja" \
  -H "x-api-key: $ANTHROPIC_COMPLIANCE_ACCESS_KEY" \
  -H "anthropic-version: 2026-10-21"
```